Sofia's infrastructure team has opposite complaints about Claude Code's auto mode classifier. It keeps flagging routine deploys to a staging namespace that resets nightly, and its defaults don't cover the team's own rule about production Terraform changes.

Loosening and tightening use different lists. She adds to `autoMode.allow` when the classifier repeatedly flags a routine pattern the default exceptions don't cover. She adds to `autoMode.soft_deny` for destructive risks specific to her environment that the defaults miss, or to `autoMode.hard_deny` for actions to block even when the user asks for them.

```json
{
  "autoMode": {
    "allow": [
      "$defaults",
      "Deploying to the staging namespace is allowed: staging is isolated from production and resets nightly"
    ],
    "soft_deny": [
      "$defaults",
      "Running terraform apply in infra/terraform/prod/ needs an explicit request: production infrastructure changes go through the review workflow"
    ]
  }
}
```

The `"$defaults"` string belongs in every list she sets, so no built-in rules are lost.